**Using an existing service inside a Java tool**

*My app already has a service object that fetches weather. With the Claude Java SDK's tool runner, can a tool call that instance, or does the logic have to live in the input class?*

The tool can call your instance. In the tool runner (beta), which runs tools when Claude calls them, a `BetaRunnableTool` pairs an input class with a function. That function is a lambda, so it can use objects from your application. Below, `WeatherService` stands in for a class you already have, such as a database client or an API wrapper.

```java
@JsonClassDescription("Get the current weather in a given location")
static class GetWeather {
    @JsonPropertyDescription("The city and state, e.g. San Francisco, CA")
    public String location;

    @JsonPropertyDescription("Temperature unit, either 'celsius' or 'fahrenheit'")
    public String unit;
}

static class WeatherService {
    String currentWeather(String location, String unit) {
        return "{\"temperature\": \"20°C\", \"condition\": \"Sunny\"}";
    }
}

void main() {
    WeatherService weatherService = new WeatherService();

    BetaRunnableTool getWeather = BetaRunnableTool.of(
        GetWeather.class,
        input -> BetaToolResultBlockParam.Content.ofString(
            weatherService.currentWeather(input.location, input.unit)));
}
```